**Q: I asked for a never-expiring MCP webhook and now regret it. Am I stuck with the lifetime from my first subscribe?**

You aren't. In SEP-3415, the MCP Events Extension proposal created 2026-10-05, every `events/subscribe` refresh against an existing subscription key grants the TTL (time to live) again, under the same rules as the initial subscribe. The refresh carries its own `ttlMs` suggestion, which may differ from the earlier one, and the server returns a fresh `refreshBefore` expiry.

To convert a no-expiry subscription back to a finite one, refresh it with a finite value such as `"ttlMs": 3600000` (one hour). The same mechanism lengthens or shortens your refresh cadence. The server may clamp the suggestion, so schedule from the new `refreshBefore`, and keep refreshing before it once the grant is finite.